The `financial-statements` skill in Anthropic's finance plugin (knowledge-work-plugins repository) compares two ways of preparing a cash flow statement in its GAAP notes on ASC 230 / IAS 7. It describes the indirect method as the most common: the statement starts with net income and adjusts for non-cash items. The direct method, by the skill's account, is permitted but rarely used, and it requires a supplemental indirect reconciliation.